An agent that calls tools hundreds of times ends up carrying results it no longer needs, and the Claude Messages API can clear them on the server. A developer who wants that behavior must opt in to a beta, because the capability has beta status on all Claude models. The opt-in is a beta header named `context-management-2025-06-27`, sent with the request. The feature it enables is called context editing, and it also covers clearing thinking blocks from earlier turns.